A freelance developer wants to rename the deployment and resize its container without editing any TypeScript. The AWS CDK stack in anthropics/riv2025-long-horizon-coding-agent-demo, Anthropic's archived re:Invent 2025 demo, accepts six options through the `-c` flag on `cdk deploy`.

| Option | Default | Meaning |
|---|---|---|
| `projectName` | `claude-code` | Project name prefix |
| `environment` | `dev` | dev, staging or prod |
| `cpu` | `2048` | CPU units, where 1024 = 1 vCPU |
| `memory` | `8192` | Memory in MB |
| `useFargateSpot` | `false` | Use Spot instances |
| `logRetentionDays` | `7` | CloudWatch log retention |

Left alone, then, he gets a `claude-code` stack in `dev` with 2 vCPU, 8192 MB of memory, no Spot instances, and a log retention of 7 days. Each value he wants to change gets its own `-c`:

```bash
cdk deploy -c projectName=my-agent -c environment=prod
```